**Is there an API call that shows how much each person in our org is allowed to spend and how much they've already used?**

Yes, if yours is a Claude Enterprise organization. The Claude API's List Effective Spend Limits endpoint, part of the beta organization API, reports two figures for every member: the effective spend limit that applies to them and their spend so far in the current period.

```bash
curl https://api.anthropic.com/v1/organizations/spend_limits/effective \
    -H 'anthropic-version: 2026-10-21' \
    -H "Authorization: Bearer $ANTHROPIC_API_KEY"
```

Check your organization type first. The endpoint serves Claude Enterprise organizations only, and Claude Console organizations are not supported. Its documented error for this endpoint is HTTP 400 with `organization_type_not_supported` in `error.details.error_code`.